Authentication on anthropic.com, claude.ai and console.anthropic.com uses three cookies that Anthropic sets itself as a first party. Visitors cannot refuse them, because Anthropic classes them as necessary cookies. The shortest-lived, lasting 1 hour, is `sessionKeyV2`. The one with a 12-hour lifespan is `activitySessionId`, and the longest-lived, at 1 month, is named `sessionKey`.